Coming from hash-heavy code, the author of a Ruby timesheet assistant writes `input["a"]` and ends the method with a bare integer, then stops to check what shape the Claude SDK uses in each direction.

For the beta tool runner in the Claude Ruby SDK, a tool subclasses `Anthropic::BaseTool` and its `call(input)` method runs when Claude requests it. Fields are read as methods, such as `input.a`. The method returns a string, which becomes a single text content block, so a number needs `.to_s` and structured data goes through `JSON.generate({...})`.

```ruby
class CalculateSumInput < Anthropic::BaseModel
  required :a, Integer, doc: "First number"
  required :b, Integer, doc: "Second number"
end

class CalculateSum < Anthropic::BaseTool
  doc "Add two numbers together"
  input_schema CalculateSumInput

  def call(input)
    (input.a + input.b).to_s
  end
end
```

A tool reporting several values would end with something like `JSON.generate({hours: 38, overtime: 2})`.